Putting together a team of humans and agents takes intention and skill, and it is a better picture of the current shift in AI use than "donning an AI super suit". The shift is happening in many teams as agents grow more capable. Claude Academy's course "Building Effective Human Agent Teams (Beta)" describes it as the move from single-player AI, where AI assists with tasks on request, to multiplayer AI.